A faster workflow and less manual overhead were the results that Precision Medicine Group reported from an AI assistant whose work ranged from legacy ETL (extract, transform, load) migrations to production-ready pipelines built at machine speed, "with logic quality we can trust." The assistant was Maia, Matillion's Claude-powered tool. The assessment, quoted in Anthropic's case study of Matillion, came from Ammad Baig, the group's Director of Enterprise Data & AI Services.